Choosing a predefined IAM role in Claude Models on Google Cloud (Anthropic managed) comes down to how far an identity must go, since each role contains the one below it. Reading workspace resources through `get` and `list` permissions calls for Claude Viewer (`roles/claude.viewer`). Creating or changing those resources calls for Claude User (`roles/claude.user`). Permissions checked on the Anthropic organization call for Claude Admin (`roles/claude.admin`). Whichever you pick, grant it on the Google Cloud project.